Prompts and responses from OpenAI-compatible requests to Claude are sent to any telemetry destination that is set to Full content, in addition to the trace span. This followed from a December 15, 2026 change in which API tracing started to cover the OpenAI-compatible endpoint, `POST /v1/chat/completions`. In your traces, those requests appear under the span name `anthropic.chat.completions.create`.